Looking at two consecutive daily runs, a developer at a crossword-puzzle publisher notices that the Access Transparency verifier keeps reading events it already handled yesterday, and he suspects wasted work or a broken cursor.

The repetition is deliberate. `axt-verify run`, which checks events against the beta Access Transparency transparency log, begins reading the Activity Feed 7 days before the newest event the previous run read, measured by `created_at`. Starting earlier means that events listed late or out of order are still picked up rather than skipped.

The window has room to spare: the feed's delivery time is 2 business days, and 7 days is longer, so a late-arriving event still lands inside a later run's window. If he needs a different duration, the `--overlap` flag changes it. Events read again are also compared with what the earlier run recorded.